Prior-turn thinking blocks are the thinking content from earlier turns of a Claude API conversation. With thinking enabled on a model that strips them, the prompt cache is invalidated on the server side. The result is `cache_creation_input_tokens` near the full conversation size on each request. Diffing request payloads cannot localize this write, and neither can cache diagnostics, the opt-in feature that compares requests server-side on platforms that have it. The case is identified from which model is in use.